Two services at a property-management firm call Claude on Amazon Bedrock. The tenant chat uses a `bedrock-mantle` endpoint, and the lease-abstraction job uses the InvokeModel API. Both share a helper that sets an `anthropic-beta` header, yet only the chat shows any sign of the beta.

The InvokeModel API does not take Claude beta names from a header. It looks in the request body, in an array called `anthropic_beta`, where each element holds a single name:

```json
"anthropic_beta": ["thinking-binding-controls-2026-08-01"]
```

A second beta becomes a second element, not a comma-joined string. The helper therefore needs two paths: the header for `bedrock-mantle` endpoints and the body array for InvokeModel. The names are spelled the same in both places. Since not every platform accepts every beta, the team should also confirm that each one is accepted where it is sent.